**Message threads and zero data retention**

Message threads, meaning `/v1/messages` requests with the `thread` parameter, are not eligible for zero data retention (ZDR). This beta feature of Claude Platform keeps the conversation, system prompt, and tools in server memory for a limited time between turns. The ineligibility is confined to threads themselves: using them does not affect your use of other features that are ZDR eligible.